HIPAA readiness on Claude Platform extends to requests in which a user-defined tool sets `eager_input_streaming` to `true`, so that Claude's tool input reaches the client in fragments that the server has not buffered or validated as JSON. The HIPAA status for this way of streaming is Eligible, and the applicable endpoint is `/v1/messages`. The HIPAA-eligible feature described here is fine-grained tool streaming, which is available on every Claude model.